A chat application streams replies from the Claude API. One reply breaks off partway with a failure, and the developer is puzzled that his handling for failed HTTP statuses never ran, since the request had already succeeded.

The shared rules of the Claude SDKs, in the CLAUDE.md of anthropics/anthropic-sdk-rust, explain the cause. An `error` event in a stream arrives after a 200 response. For that reason it never gets the error class for an HTTP status or for an error code, the classes to which ordinary failed responses are mapped. Those mid-stream failures are told apart by the `error.type` in the event. The developer keeps his status-based handling for requests that fail outright and adds a separate branch that reads `error.type` for failures that arrive inside the stream.